When a Zoom REST API call fails, Zoom returns a numeric error code, and an app can translate it into a plain sentence for the user. The partner-built Zoom plugin in anthropics/knowledge-work-plugins recommends such user-friendly messages in its rest-api skill's common-errors reference. Known codes are stored in an object named `errorMap`, keyed by code. A code missing from that object produces "An unexpected error occurred. Please try again." The lookup and the fallback share one return line:

```javascript
return errorMap[error.code] || 'An unexpected error occurred. Please try again.';
```

That line ends the reference's example function, `getUserFriendlyError(error)`.